Marcus does demand generation for a company that sells accounting software to other businesses. His buyers spend time on LinkedIn, and he needs to put paid posts in front of the right professionals and collect their details as leads.

The Adspirer plugin in the Claude marketplace has LinkedIn Ads tools that handle three things: sponsored content, lead generation forms and audience targeting. Those correspond to the paid posts, the lead collection and the choice of who sees the ads in Marcus's plan. He uses them by asking in natural language. An example prompt from Adspirer combines sponsored content with targeting: "Set up a LinkedIn sponsored content campaign targeting CFOs in the finance industry." LinkedIn Ads is one of four platforms the plugin manages, alongside Google Ads, Meta Ads and TikTok Ads.